Hana teaches pottery classes and has never built an automation. She knows what she wants, which is for each sign-up to be recorded and for her two assistants to be told, but she has no idea how to configure it, and she does not want something half-finished going live.

With the Zapier connector for Claude, Hana describes the automation in plain words. Claude then builds it and tests it, and turns it on when she approves. Her approval is the step that switches it on. The Zapier listing gives an example close to hers: a form submission adds a Google Sheets row and emails your team. Zapier calls these automations Zaps, and once one is on it runs by itself.